**Q: Which beta header do I send for Managed Agents calls in the Rust SDK?**

I've used raw HTTP before and expected to attach a beta header by hand. Where do I set it on the Rust client when I create agents?

**A:** You don't set it. In the Anthropic Rust SDK, the Managed Agents methods sit under `client.beta()`, and each of them adds its own beta header to the request. Agents are reached through `client.beta().agents()` and environments through `client.beta().environments()`. A create call therefore needs only its params value:

```rust
use anthropic::types::beta::agents::AgentCreateParams;

let params = AgentCreateParams::builder()
    .name("Coding Assistant")
    .model("claude-opus-5-6")
    .build();
let agent_id = client.beta().agents().create(params).await?.id;
```

Here `client` is your configured SDK client, and the snippet contains no header handling because the method supplies it.